Often the best reason to contact a prospect is an event on its calendar, according to the S&P Global plugin's tear-sheet skill, which gives the sample opener "I noticed you have your Investor Day coming up in Q2...". Upcoming earnings dates, pending divestitures, product launches and regulatory milestones are treated as the same kind of natural engagement window. Earnings call commentary and M&A data on pending transactions supply them. The skill's Sales / Business Development template gathers these catalysts at the end of its Recent News list, under the label "Coming Up:".